**Q: I upgraded Claude Code and task handling works differently now. What changed, and was there a way back to the old behavior?**

The change came in Claude Code 2.1.16, released January 22, 2026. That version added a new task management system with new capabilities, including dependency tracking.

A fallback arrived one day later. Claude Code 2.1.19 (January 23, 2026) added the environment variable `CLAUDE_CODE_ENABLE_TASKS`, and setting it to `false` kept the old system:

```bash
CLAUDE_CODE_ENABLE_TASKS=false claude
```

That switch was introduced as a way to keep the old task system temporarily, so it should not be treated as a permanent setting. Run `claude --version` to see which release you have installed.